Changes to CI/CD configurations can have unintended consequences, and for that security reason workflow files are off limits when Claude works on a repository through GitHub. The block comes from permissions: workflow write access was not given to the GitHub App for Claude. Users of the Claude Code GitHub Action (anthropics/claude-code-action) therefore can't have Claude edit those files, though the action's FAQ says the decision may be reconsidered in the future.